**Why secret values stay out of a shared modernization assessment**

An assessment of a legacy system gets passed around and committed to version control, so any credential value quoted in it would travel along. Secrets can turn up in more than one place: the security scan reports them, and the Technical Debt findings quote hardcoded config as well. For that reason masking covers every part of `ASSESSMENT.md` regardless of which agent found the item, and Security Findings refers readers to "Credential inventory in SECRETS.local.md (gitignored; not for sharing)". These instructions to Claude come from the modernize-assess command of the code-modernization plugin.